A language-tutoring app needs its agent to remember, from one lesson to the next, which verb forms a learner keeps missing. The developer has been stuffing notes from earlier lessons into each opening message. Her team operates a self-hosted Claude Managed Agents server and runs its own workers, the processes that execute the agent's built-in tools such as `bash`.

Agent memory in Managed Agents is the feature that keeps memory across sessions, and the hosted service's memory examples apply to her server. One requirement comes with running your own workers: they need a writable `/mnt/memory` directory, as is done for memory stores in self-hosted sandboxes.

Before she moves the lesson notes into agent memory, she makes sure that each of her workers has `/mnt/memory` and can write to it.